**Clicked Add on our Azure key in Claude Enterprise and it's just sitting there. How long is normal, and does the key cover our older data too?**

Allow up to 30 seconds for the check. If it succeeds, **Encryption key configured.** appears and you click **Done**. If it fails, you see **The encryption key couldn't be added.**, and you need to find the cause and try again. A missing organization tag on the Azure Key Vault key is one thing that makes verification fail.

As for coverage, a customer-managed encryption key (CMEK) on Claude Enterprise protects data written from the time it's added onward. Let your users know which features changed once the key is configured.